The Claude API's preserved-thinking prefix check verifies that the conversation before a replayed thinking block is unchanged, and it ignores several formatting differences: string content versus a single text block of the same text, leading or trailing whitespace of a text block, whitespace-only text blocks, JSON key order, and `1` versus `1.0`. For example, these two values compare as equal:

```json
{"a": 1, "b": 2}
```

```json
{"b": 2, "a": 1.0}
```